**The requesting AWS account as the home of a platform's EFS bucket**

The requesting account is the AWS account from which a platform, a company serving Claude to its own end customers through Amazon Bedrock, makes its requests. With Enterprise Frontier Safeguards (EFS), which keeps retained prompts and responses in customer-controlled storage, this account is where the S3 bucket should live whenever the platform holds the bucket itself. Creating the bucket in some other AWS account has a cost: the transcripts that the platform receives can leave out its system prompt and its tool definitions.